**`selection:extendLeft`'s cursor and `selection:openLink`**

`selection:extendLeft` (Shift+Left) normally extends the active selection one column left in Claude Code's fullscreen mode. It has a second role from v2.1.348: at an empty prompt with nothing selected, it shows a cursor in the conversation. Arrow keys move that cursor, and Shift+arrow keys select text. `selection:openLink` (Ctrl+]) opens the link under the cursor and also requires v2.1.348 or later. Both actions belong to the `Scroll` keybinding context, available when fullscreen rendering is enabled.